Sam, a backend developer at Acme, wants two nudges while Claude Code works: a frequent one about code review and an occasional one about gateway errors. He adds `spinnerTipsOverride` to his user settings, `~/.claude/settings.json`, on v2.1.247 or later, which tip objects and `label` require:

```json
{
  "spinnerTipsOverride": {
    "label": "Acme tip",
    "tips": [
      "Run /review before opening a PR",
      {
        "id": "gateway-errors",
        "text": "Seeing 5xx errors? Check the gateway status page first",
        "cooldownSessions": 5,
        "priority": 2
      }
    ]
  }
}
```

Both tips appear in the spinner as `Acme tip: ...` rather than `Tip: ...`. The plain string gets the defaults, so it can come up again in the very next session. Once `gateway-errors` has been shown, it stays hidden until five sessions later, and its `id` preserves that cooldown when Sam adds or reorders tips. When it and a priority-`0` tip such as the string have gone unshown equally long, `gateway-errors` goes first.